A Claude Code policy deployed only to developers' devices, as endpoint-managed settings, has no effect on cloud sessions that run in Anthropic-hosted environments. When the environment is self-hosted, a session does additionally read the managed settings file in the runner image, with settings precedence determining when that file takes effect. For organizations whose developers run cloud sessions, the recommended step is to add a second configuration delivered from Anthropic's servers: server-managed settings, offered with Claude for Teams and Claude for Enterprise.